**`/product-legal:matter-workspace switch <slug>`**

`switch` sets the active matter (the client engagement currently being worked on) in Anthropic's claude-for-legal product-legal plugin. The slug is the matter's folder name. The matter-workspace skill gives Claude three steps. First, confirm that `matters/<slug>/matter.md` exists, and offer `/product-legal:matter-workspace new <slug>` if it does not. Second, edit the `Active matter:` line in the practice-level CLAUDE.md, the plugin's practice profile, to read:

```
Active matter: <slug>
```

Third, show the `matter.md` summary so the user can confirm they are on the right matter.